**Q: Funny thing: a workflow's title quoted a phrase from my prompt almost word for word. I thought the platform generated those labels from a template?**

**A:** They're model-written. When a Claude Managed Agents (beta) agent starts a workflow run, the `workflow_run.created` event carries a `name` and `description` for the run and for each of its phases. The model writes that text, so it can echo wording from your request, which is what you saw. The run's `name` has one exception: it can instead be a name the server assigned. Either way, display these strings as labels, and identify the run by `workflow_run_id` and each phase by its `id`.